**Q: I sent a session update with one new tool and all the other tools disappeared. I thought updates merged?**

They don't merge. For a Claude Managed Agents session (beta, header `managed-agents-2026-04-01`), an update to `tools` or `mcp_servers` is a full replacement. Whatever array you provide becomes the entire new value, so an array with one tool leaves the session with one tool.

To add an entry and keep the others, follow three steps:

1. `GET` the session to read the current array.
2. Modify that array, for example by appending the new tool.
3. `POST` the complete array back.

The underlying agent wasn't affected by your update, because these changes are session-local. Send a full array again, while the session is `idle` with no open workflow run, to restore the missing tools.